**Running several validations at once from one slash command**

When code quality checks, security scanning, a dependency audit and performance profiling should all run simultaneously, a single Claude Code slash command can coordinate them. The template for this declares `allowed-tools: Bash(*), Read`, launches the checks in parallel, polls every process for progress, and ends with a summary followed by results collated from each check:

```markdown
[Poll each process and report progress]

All validations complete. Summary:
- Quality: PASS (0 issues)
- Security: WARN (2 minor issues)
- Dependencies: PASS
- Performance: PASS (baseline met)

Details:
[Collated results from all checks]
```

Anthropic's plugin-dev plugin, in the claude-plugins-official repository, calls this the Parallel Execution Pattern in its command-development skill's advanced-workflows reference.